Before a design review, the developer of a funeral florist's ordering assistant has to explain who does what when the model needs a function it hasn't seen yet. A colleague assumes that the app must catch the search, look up schemas and send them back.

With Claude Platform's server-side tool search tool, on Claude 4.5 and later models, the API handles the middle of the process. Setup consists of a search entry such as `tool_search_tool_bm25_20251119` in `tools` and `defer_loading: true` on tools that should wait. Four steps follow:

1. Claude searches when it needs additional tools.
2. The API runs the search and returns matches as `tool_reference` blocks, which point to tools in the catalog.
3. The API automatically expands those references into full tool definitions.
4. Claude selects from the discovered tools and calls them.

The app then runs the called tool and returns a `tool_result`.